`.addUserMessage("...")` is a method on `MessageCreateParams.builder()` in the Anthropic Java SDK that adds a user turn to a Claude request from a plain string. In the quickstart it is chained with `.model(Model.CLAUDE_OPUS_5_6)` and `.maxTokens(1000)`, and `.build()` closes the chain. The finished parameters are passed to `client.messages().create(params)`, whose return type is `Message`.

```java
var params = MessageCreateParams.builder()
    .model(Model.CLAUDE_OPUS_5_6)
    .maxTokens(1000)
    .addUserMessage("How do solar panels work?")
    .build();

Message message = client.messages().create(params);
```